**Decision Guide: Which Message to Use While an MCP Task Runs (SEP-1686)**

These choices apply to SEP-1686 (Tasks), the Model Context Protocol (MCP) proposal created 2025-10-20 and preserved as a historical record of the experimental tasks feature in the `2025-11-25` specification. Two identifiers are involved: the request ID of the original call and the task ID that the client generated in order to poll for state and results.

**You want to begin polling, and notifications work on your connection.** Wait until the server sends `notifications/tasks/created`, then call `tasks/get`. This is the standard and recommended sequence.

**You want to begin polling, but notifications cannot reach you.** This happens on sHTTP (streamable HTTP) when the client or the server has no support for SSE (Server-Sent Events) streams. You may call `tasks/get` proactively with exponential backoff. The technique is nonstandard, may produce needless polling when the server has no task support, and is meant only as a fallback for constrained environments.

**You want to stop the work.** Send `notifications/cancelled`, aimed at the original request ID. The associated task moves to `cancelled` status as a consequence. The design keeps request cancellation cleanly separated from task lifecycle management.

**You want to report progress.** Treat progress notifications as belonging to the initial request's lifecycle, ending when its response is sent. SEP-1686 preserved this boundary deliberately. Had the server answered synchronously with task metadata, progress would have needed to continue past the response, widening the implied meaning of "operation" to include tasks that outlast the request/response pair.

**You want to tie a message to the task itself.** The `modelcontextprotocol.io/related-task` metadata key associates related messages with a task, and future task-based progress can be attached through it.